The citations setting in the Claude Messages API is expressed as one true-or-false value in a field called `enabled`. Two types carry it. The one where the boolean defaults to `false` is `CitationsConfig`. The one where the boolean is optional and can be omitted is the param counterpart, `CitationsConfigParam`. An object that sets the value to true looks like this:

```json
{ "enabled": true }
```